Keeping a kind of content, such as tool inputs, out of OpenTelemetry events from cloud Cowork sessions calls for a change at the organization level: on a Team or Enterprise plan, save a **Content capture** selection without it in **Organization settings > Data and privacy**. Omitting the category from the device-level `otlpContentCapture` key isn't dependable for cloud sessions while the saved checkboxes still include that content.